A platform engineer collects full API traffic from Claude Code into a folder and wants a running list of logged responses without opening every body file. Claude Code already writes one. When `OTEL_LOG_RAW_API_BODIES` is set to `file:<dir>`, it saves untruncated Anthropic Messages API bodies as `.request.json` and `.response.json` files under that directory. It also appends one line to `index.jsonl` there for each response it logs, and that line holds no message content.

```bash
export CLAUDE_CODE_ENABLE_TELEMETRY=1
export OTEL_LOG_RAW_API_BODIES=file:/var/log/claude-bodies
```

The variable works from the shell, user settings or managed settings, and is ignored in project and local settings. The body files can contain the full conversation history, though extended-thinking content is always redacted. Ship the directory with a log collector or sidecar rather than through the telemetry stream.